A junior developer on a fitness-class app keeps catching rejected calls from the video library and cannot tell whether the fault lies in timing, in the values he passes, or in a setting someone switched off. The Zoom plugin's troubleshooting guide for the Zoom Video SDK on the web has an error table that separates these cases.

`IMPROPER_MEETING_STATE` means the client is not in a meeting, which usually comes from calling something at the wrong lifecycle stage; the guide's lifecycle order is `createClient() → init() → join() → getMediaStream()`. `INVALID_PARAMETERS` means the parameters are wrong, a bad user ID being one example. `OPERATION_LOCKED` means a property is locked, commonly because the feature is disabled.